Counsel must confirm a recommended response to an incoming DMCA takedown before anyone executes it, because the document holding it is a structured intake scan and not a legal merit opinion. That document is attorney-client and/or work-product material, so it stays inside the privilege circle and needs scrubbing before attachment to a counter-notice submission. It sets out the notice, assessment, options, deadlines and a checklist of immediate actions: legal hold, business impact, matter log entry and assigned counsel. The takedown skill in Anthropic's claude-for-legal ip-legal plugin saves this respond-mode triage memo as `<matter-folder>/takedown/inbound/<slug>/triage.md`.